**Which object do I start from when embedding a Zoom meeting in a web page?**

That depends on which of the two Zoom Meeting SDK for Web views you pick. The `zoom-meeting-sdk-web` skill, part of the partner-built Zoom plugin in Anthropic's `anthropics/knowledge-work-plugins` GitHub repository, separates them by entry object. Client View, the full-page option with the familiar Zoom UI, is driven through the `ZoomMtg` object. Component View, the embeddable option, works through a client that you create yourself with `ZoomMtgEmbedded.createClient()`:

```ts
import ZoomMtgEmbedded from '@zoom/meetingsdk/embedded';

const client = ZoomMtgEmbedded.createClient();
```

A call such as `ZoomMtg.checkSystemRequirements()` goes through the Client View object, while `client.init()` and `client.join()` on the created client belong to Component View.